Picking up what changed since the last sync of on-machine Claude Enterprise sessions means asking about latest activity. Brand-new sessions and messages may need a short while to appear, typically minutes, and a just-started session that is missing is not necessarily uncaptured. The Compliance API local session list selects sessions whose final inference call happened at or after a given time, keeps the same order and paging, and allows `created_at` filters alongside. The parameter that does this is `updated_at.gte`.